Six citations out of six can load, match their quoted text and back their claims while the brief still falls short. That happened on two consecutive passes in a Claude Cookbook run on EV fast-charging economics, whose model setting defaults to `claude-sonnet-5-5` and whose results will likely vary when repeated. The rubric also had criteria on quantification and on the kind of document cited, and at least one of those was unmet each time. The grader agent in Outcomes, the rubric-checking feature of the Claude Managed Agents beta, therefore returned `needs_revision` on both passes.